Daniel uses Claude Code every day and has an opinion about how it executes its hooks internally. He has heard of a Model Context Protocol (MCP) group that deals with stepping into agent operations to check or change them, and he plans to bring his suggestion there.

The MCP Interceptors Working Group is the wrong venue for it. The group standardizes the protocol-level interface for interceptors, which are validators that return pass/fail decisions and mutators that transform context payloads. It does not standardize host internals. Client-specific hook implementation details are out of scope, and the group's charter of 2026-04-21 names Claude Code's internal hook execution engine as its example. Daniel's idea would fit only if it concerned the protocol itself, such as lifecycle event hooks for MCP tool calls or how interceptors are discovered and invoked through JSON-RPC.